The four event types `external_key.failed`, `external_key.recovered`, `external_storage.failed` and `external_storage.recovered` in Claude API organization webhooks (beta) have no test event. The `external_key` pair, which covers customer-managed encryption keys, starts only when your key management service (KMS) really refuses a key. The `external_storage` pair, which covers customer-owned storage buckets, starts only from the check that Anthropic runs on those buckets each day.